An events technician, Adaeze, runs a Windows tool that plays a pre-recorded sponsor reel into a Zoom session before a keynote. Starting the reel works; now she needs a button that ends it when the speaker walks on.

The Windows Send Raw Video example in the partner-built Zoom plugin (anthropics/knowledge-work-plugins) has a short function for this, `StopVirtualCamera()`. It asks the Zoom Video SDK for the video helper again through `sdk->getVideoHelper()`, and calls `stopVideo()` only when the helper it got back is not null:

```cpp
void StopVirtualCamera() {
    IZoomVideoSDKVideoHelper* videoHelper = sdk->getVideoHelper();
    if (videoHelper) {
        videoHelper->stopVideo();
    }
}
```

The function is the counterpart of the example's `StartVirtualCamera()`, which registers the custom video with `setExternalVideoSource` and calls `startVideo()` on the same `IZoomVideoSDKVideoHelper` type. Adaeze can call `StopVirtualCamera()` from her button's handler.